Before giving a tool to agents in Claude Managed Agents (beta), ask what happens if it is called a second time for the same task. The answer should be that a repeat call is safe. The situation can arise whenever the session's agent writes a workflow, a program that runs many agents in session threads that the server creates. One piece of work is not limited to one thread: more than one can be created for it within a single workflow run.